# The Zoom Whiteboard MCP Tool Catalog

The Zoom plugin is a partner-built Claude plugin in Anthropic's knowledge-work-plugins GitHub repository. It helps with planning, building and debugging Zoom integrations. Among its reference files is a tools reference for Zoom Whiteboard MCP, the MCP (Model Context Protocol) server through which Claude can work with Zoom whiteboards.

The plugin presents its catalog as the current result of `tools/list`, the request that asks an MCP server which tools it offers. The result was taken from this endpoint:

```
https://mcp-us.zoom.us/mcp/whiteboard/streamable
```

According to the reference, the server exposes eight tools:

1. `create_a_whiteboard_for_brainstorming`
2. `list_whiteboards`
3. `create_a_whiteboard`
4. `get_a_whiteboard`
5. `create_a_whiteboard_by_script`
6. `update_a_whiteboard_metadata`
7. `create_a_whiteboard_for_meeting_summary`
8. `create_a_whiteboard_for_strategy_analysis`

The plugin's Whiteboard MCP guide does not cover all eight in the same way. Two of them belong to its read workflow. The first, `list_whiteboards`, lists the whiteboards accessible to the current user or admin context. The second, `get_a_whiteboard`, retrieves one whiteboard by its `whiteboard_id`.

The remaining six tools create or update whiteboards: five have names that begin with `create_a_whiteboard`, and one is `update_a_whiteboard_metadata`. Each of these six carries the same note in the catalog: "Available on the Whiteboard MCP surface; validate request schema before use". A developer can therefore follow the guide's read workflow for listing and retrieval, while any create or update call should first be checked against the tool's request schema, meaning the definition of the inputs that the tool accepts.